Two routes lead to a specific event in the Claude Console session viewer, the Developer- and Admin-only view of a Claude Managed Agents (beta) session. If the viewer is already open, select a mark on the timeline minimap to jump to its event. If you want a link that lands on the event directly, for instance in a bug report, add this to the session URL:

```
?event={event_id}
```